`gh api repos/example-org/research-agents --jq '.id, .owner.id'` prints two numbers: first the GitHub repository's ID, then the ID of its owner. Substitute your repository's full name for `example-org/research-agents`. The values go into the `repository_id` and `repository_owner_id` claims of an `anthropic_federation_rule` for GitHub Actions, managed with the Anthropic Terraform provider on the Claude API. Although the IDs are numeric, the Terraform variables that hold them are declared as strings.